A corporate development manager wants to see how richly the market prices each of her company's rivals, both on results already reported and on forecasts. The Task 3 workflow of the initiating-coverage skill in Anthropic's financial-services repository calculates five multiples per peer. EV is enterprise value, LTM is Last Twelve Months, NTM is Next Twelve Months, and P/E is price to earnings.

```
EV/Revenue (LTM) = Enterprise Value / LTM Revenue
EV/Revenue (NTM) = Enterprise Value / NTM Revenue (est.)
EV/EBITDA (LTM) = Enterprise Value / LTM EBITDA
EV/EBITDA (NTM) = Enterprise Value / NTM EBITDA (est.)
P/E (NTM) = Market Cap / NTM Net Income (est.)
```

Revenue and EBITDA each get a trailing and a forward version. P/E is calculated only on NTM estimates, and it alone uses market cap as the numerator instead of enterprise value.